A research group runs a paper-summarizing job on a lab computer that several people log in to. The developer starts the Java program with the Claude API key typed into the launch command, as a `-D` flag that sets `anthropic.apiKey`.

That works, but other users of the same computer might be able to read the command line, key included. For a credential set outside the code, the Anthropic Java SDK's environment variables are the right place: `ANTHROPIC_API_KEY` for an API key, or `ANTHROPIC_AUTH_TOKEN` for an access token. The same call picks them up:

```java
AnthropicClient client = AnthropicOkHttpClient.fromEnv();
```

The `-D` flag should be deleted once the variable is set. A system property takes precedence over its matching environment variable, so a leftover `anthropic.apiKey` would remain the value in use and would still appear on the command line.